An algorithmic philosophy, as Anthropic's algorithmic-art skill defines the term, is a computational aesthetic movement that is then expressed through code. The skill, part of the anthropics/skills repository, offers Claude a comparison for writing one. Claude is asked to consider the approach of writing a manifesto for a generative art movement, with the following phase devoted to writing the algorithm that brings the manifesto to life.